Schemas for Claude structured outputs (JSON outputs and tools with `strict: true`) can use every basic type: object, array, string, integer, number, boolean, and null. They can also use `required`, `pattern`, `$ref`, `$defs`, `definitions`, and `default` on any supported type. For objects, `additionalProperties` must be `false`, and any other value returns a 400 error. Some rules differ on Claude 5.5 and earlier models.

```json
{
  "type": "object",
  "properties": {
    "title": { "type": "string" },
    "copies": { "type": "integer", "default": 1 }
  },
  "required": ["title", "copies"],
  "additionalProperties": false
}
```